**Q: Two Managed Agents TypeScript examples seem to contradict each other. One sends `user.message` after opening the stream, the other sends it before starting the loop. Which one has the typo?**

Neither does. They are two different client patterns for custom tools in Claude Managed Agents, and their orderings are opposite.

- **Basic streaming loop:** open the event stream with `client.beta.sessions.events.stream(session.id)` first, then send the `user.message`.
- **Reference custom tool loop** (the version that reconnects, restarts and retries sends, on `@anthropic-ai/sdk` 1.19.0 or later): send the `user.message` first, then start the loop.

The reference loop reads the session's history on startup and ends immediately if the last turn there is over, which is why the message has to go out ahead of it. When you switch from one pattern to the other, move the send as well.